A wedding photographer wants his cards to carry a web address in his studio's name. He has one name in mind that might be taken, and he also owns an older domain he has never used.

Instant Website by WeInc, a plugin in the Claude marketplace, publishes sites on a weinc.app address, and it also handles a user's own web address. Claude can check whether a name is free, using the check_domain tool, or connect a domain the user already owns, using connect_domain. The photographer can ask Claude about the new name, or ask it to connect the old domain. One condition applies: having his own domain is part of a paid WeInc plan, while the weinc.app address is free.